The `claude_code` system prompt preset determines whether Claude Code supplies its own delegation instruction on Claude Opus 5. A delegation instruction is guidance on when the model should hand work to subagents, which are helper agents. Claude Code adds it only when that preset is in use. A custom system prompt does not get it, and neither does an omitted one. In those two cases the developer should write the instruction, for example limiting delegation to large, independent, parallelizable tasks and keeping spawn counts low.